Delete project, the Compliance API endpoint for Claude Enterprise organizations, should be called again with backoff when a delete of a project in the new projects experience times out or returns a 5xx response. The rule applies only if there is no `x-should-retry: false` header, since that header means the call should not be repeated. Retrying is expected here, as a project with many sessions can take several calls to delete.